**How narrow should my location be when searching Candid in Claude?**

*I figured a big region would give me the best results, so I asked Claude for organizations in the Northeast using the Candid connector. Is casting a wide net the right approach?*

For location, go the other way. Searches through the Candid connector work best when the place is specific, and "organizations in the Northeast" is too broad.

Two phrasings at a good level of detail are "nonprofits in Brooklyn, New York" and "foundations serving rural Montana communities." The first names a borough and state, and the second names a state and the kind of community served. Pick the particular place you care about and put it in your request. The connector, which searches Candid's nonprofit and foundation data, is in beta for paid Claude plans.